**Q: A teammate says our CLAUDE.md can pull in other files, so we don't need to keep everything in one place. Is she right?**

She is. Since Claude Code version 0.2.107, CLAUDE.md files can import other files. To use the feature, add an @ sign followed by the file's path to `./CLAUDE.md`:

```markdown
@path/to/file.md
```

Claude Code then loads that additional file on launch. Replace `path/to/file.md` with the path of the file you want included. The import feature is the only change that the changelog lists for 0.2.107.